Asking for advice does not guarantee getting it. On Anthropic's internal agentic-coding benchmark, 279 attempts had to be re-run because the advisor model was turned away under load, and other consults timed out. Per attempt, 1.35 consultations arrived out of 1.39 requested. These numbers come from Claude Opus 5.5 acting as executor, the model doing the task, with Claude Fable 5.1 as advisor. An earlier pairing that used Claude Opus 5 as executor averaged about two consultations per attempt.